A Claude Messages API request that adds no new tool result can still be rejected because of a running result from earlier in the conversation. When debugging async tools, follow the path at the start of the message, such as `messages.2.content.0`, instead of assuming that the latest message is at fault. It leads to the call's running result, however old. This is how the 400 error `only when the call's tool is a custom tool that the request defines` reports its location.